A code review before switching a service to a new model should look for two things: a request that forces a tool call, and a request that sets sampling values. Either one can end in a 400 error on Claude Fable 5.2 (`claude-fable-5-2`). Forcing a call means giving `tool_choice` the type `any` or the type `tool`, and both are refused. For sampling, the fields to search for are `temperature`, `top_p` and `top_k`. Some values of these fields trigger the error, so they are best removed.